**Q: Tagging outgoing mail to clients in the claude-agent-sdk-demos email-agent: possible?**

It is, with a listener (an event-driven TypeScript script) on the `email_sent` event. Anthropic's email-agent demo triggers that event when the user sends an email, and the handler receives the sent `Email` along with the `ListenerContext`, the object that exposes notifications and email actions. The demo's client tracker checks the recipient, shows a notification, and labels the message:

```typescript
export const config: ListenerConfig = {
  id: "track_client_emails",
  name: "Track Client Communications",
  enabled: true,
  event: "email_sent"
};

export async function handler(email: Email, context: ListenerContext): Promise<void> {
  if (!email.to.includes("client")) return;

  await context.notify(`Sent to client: ${email.subject}`);
  await context.addLabel(email.messageId, "client-sent");
}
```

The handler skips any message whose `to` field doesn't contain "client".